The mandatory refresh happens at expiry minus 30 seconds, when the Anthropic SDK must replace its cached Workload Identity Federation access token (the short-lived Claude API token exchanged from an identity provider's JWT). If the exchange fails here, the outcome is an error, since a token that near expiry is not safe to keep using. This differs from the advisory refresh at expiry minus 120 seconds, where an unreachable token endpoint leaves the SDK serving the cached token.